**Q: I've heard Anthropic's capacity-plan skill recommends revisiting a plan every month rather than setting it once. True? Any other tips in there?**

True. The capacity-plan skill in the Operations plugin of Anthropic's knowledge-work-plugins repository advises reviewing plans monthly, because capacity plans go stale fast.

It offers two more tips. One is to include all work in the plan: BAU (business as usual), projects, support and meetings. The reasoning is that people aren't 100% available for project work. The other is to plan for buffer by targeting 80% utilization, the share of capacity that gets allocated, since 100% leaves no room for surprises.